**Q: I'm writing the approval callback for the Python SDK's computer toolset. How many different tools could Claude call through it?**

The computer use tool consists of 17 tools, and the SDK's computer toolset class runs it. That class is in beta in the Python and TypeScript SDKs. Through these tools, Claude receives screenshots of a desktop and uses the mouse and keyboard.

Two constructor options are relevant. `configs` sets which members of the toolset are enabled, and `confirm` is the callable that approves or refuses each call. Neither can be changed after construction. For a computer call, `confirm` receives the tool and its input but not the screen, so your callback can't tell from them what a click at a given point does.